Attaching a customer-managed encryption key (CMEK) to a Claude Platform workspace fixes one setting: from then on, you can't turn off data retention for that workspace. The way back to a workspace that doesn't retain data is to create a new workspace and move your traffic to it. The workspace that has the key does not offer that switch.